An instruction like "format Excel reports with these specific formulas" or "when querying our database, always filter by date range first" explains how to use a tool or follow a procedure, so it goes in a Skill, a folder of instructions and resources that Claude loads when relevant. Giving Claude access to those Excel files or that database to begin with is a matter of connectivity, which the Model Context Protocol (MCP) handles. Anthropic makes this distinction in "Skills explained" and advises combining the two, with procedural knowledge in Skills and the connection through MCP.